Fewer tickets needing a person to step in is a reasonable aim for automated support routing. Manual intervention follows when a ticket is misrouted or left unclassified, and traditional machine learning systems often struggle with outliers and ambiguous inputs, frequently labeling them wrongly or falling back on a catch-all category. A classifier that is better at reading nuance and context can potentially shrink that pile. Claude brings this ability through its natural language processing capabilities.